**Audit question: half our jobs use the Anthropic SDK, half use Boto3 `InvokeModel`, all on older Claude models in Amazon Bedrock. Which half is exposed to the API version change?**

Only the Anthropic SDK half. The change is a new default inside the latest Anthropic SDK, which now sends API version `2026-10-21`. Claude models numbered 4.6 or lower don't support that version on Bedrock and can answer with a 400 error, so keep those jobs on their current SDK version and pin it.

The Boto3 jobs work differently. When `InvokeModel` is called through Boto3 or any other AWS SDK, `anthropic_version` is a field that your own code writes into the request body. The Anthropic SDK's default never reaches those requests.